**Background and foreground subagents: permission prompts**

Background subagents are the default in Claude Code, apart from certain cases that run in the foreground. A background subagent surfaces its permission prompts in your main session, and each prompt names the subagent that is asking. Pressing Esc denies that single tool call while the subagent keeps running. Foreground subagents show the same prompts you would see in the main conversation, at the moment each tool call happens.